**Q: I'm setting up my first Python Agent SDK project. Where in the options do subagents, my own plugins and the sandbox go?**

Each has its own field in `ClaudeAgentOptions`:

- `agents` defines subagents programmatically. Its type is `dict[str, AgentDefinition] | None`, so each string key maps to an `AgentDefinition`. The default is `None`.
- `plugins` loads custom plugins from local paths. It takes a `list[SdkPluginConfig]` and defaults to `[]`.
- `sandbox` configures sandbox behavior programmatically with a `SandboxSettings` value. It defaults to `None`.

All three belong in the options object that you pass to `query()` as `options`.